To have a weekly digest run automatically each week, a Cowork user turns it into a scheduled task. Anthropic demonstrates that step, along with where users can see what their organization has enabled, in the "Making it stick" portion of its webinar "Building your first workflow with Cowork," where a personal digest is built live.